# Onboarding memo: how our document service moves files with the Anthropic TypeScript SDK

Welcome to the team. Our Node.js service sends documents to the Claude API with `@anthropic-ai/sdk`, and a few habits will save you time.

We always state the content type when we know it. The SDK decides the type in a simple way: it uses the `type` set in `toFile()` or `new File()`, or the one already on a `File` or `Response` that we pass directly. Anything without a type, a stream for instance, is labelled `application/octet-stream`.

Most of our data arrives as a `Buffer`, which is not one of the four forms that the `file` parameter lists (`File`, built-in `fetch` `Response`, `fs.ReadStream`, `toFile` result). We convert it first:

```typescript
import Anthropic, { toFile } from "@anthropic-ai/sdk";

const client = new Anthropic();

async function sendText(bytes: Buffer, name: string) {
  return client.files.upload({
    file: await toFile(bytes, name, { type: "text/plain" })
  });
}

async function sendFromUrl(url: string) {
  return client.files.upload({ file: await fetch(url) });
}
```

Note the `await` on `toFile` and the argument order of data, name, options. A `Uint8Array` fits the same call. For a stream from `fs.createReadStream()`, we pass `undefined` as the name and still set `type`. In `sendFromUrl`, the `Response` goes in unchanged and brings its own content type.

Traffic in the other direction has a quirk. On a file download, the SDK's `timeout` option limits only the wait for response headers, as it does on a streaming request. That differs from a non-streaming Messages request, where `timeout` covers Claude's full response time plus reading the body, because the API sends headers only when the response is complete.